**Our internal script has been hitting `/v1/organizations/tunnels` on the Claude Admin API for a while. Is that still the way to manage tunnels, or did it get replaced?**

It has been superseded. The Claude API's Tunnels API, which includes `GET /v1/tunnels` for listing tunnels, takes over from the Admin API endpoints at `/v1/organizations/tunnels`.

Your script does not break right away, because the older Admin API endpoints remain available during a migration window. That window is the time to move your calls over. When you do, add the header `anthropic-beta: mcp-tunnels-2026-06-22`, which the Tunnels API requires. The newer API is in research preview and may change without a deprecation period.